**Fresh repository state after a Claude Code session compacts**

Once Claude Code summarizes a long conversation to fit the context window, it can go back to the repository and read the git state again. The refresh applies when the session began with such a reading. The item that gets read anew from the repository after compaction is the git status snapshot.